**Q: We mix quick lookups with the occasional slow async job. What's the rule of thumb for `thread` or no `thread`?**

Look at your late results, the results of async tool calls that you send in a later request, and estimate how many would arrive after the thread is gone. A message thread (Messages API beta, header `message-threads-2026-08-12`) expires 5 minutes after its last request. A result sent to an expired thread gets a 404, and you must then replay the full conversation.

When most late results would meet that 404, leave `thread` out and send the whole conversation on each request. When only a few would, a thread remains an option, provided that every request carrying a late result handles `thread_not_found`, which can appear even on a recently used thread.